Analytics engineering workflows that use dbt are covered by an Airflow-focused plugin in the Claude marketplace. The route by which it connects to dbt is Cosmos, as its listing states. The plugin with this dbt integration is Astronomer Data Agents, which is described as a comprehensive data engineering toolkit for Apache Airflow and Astronomer.